**`Agent aborted: auto mode classifier transcript exceeded context window in headless mode`**

This text belongs to Claude Code `-p` runs that have no permission host, meaning nothing to answer prompts. It relates to a conversation that is too long for auto mode's classifier request and that Claude Code can't compact on its own. In such a run, the action doesn't run unless a PermissionRequest hook allows it. If a background subagent requested the action, it can fail instead, with this text in its error result. The subagent and the run both keep going.